**How a lead agent spawns helpers in a Claude multi-agent team**

The Claude Cookbook notebook "Multi-agent teams under latency pressure and budgets" (published September 18, 2026) builds a team in Python on the Messages API. A *lead* agent splits the task, and *helper* agents work on the parts in parallel. The notebook defaults to `claude-fable-5-1`.

Spawning is the lead's privilege. Its tool list is `[*TASK_TOOLS, CREATE_SUBAGENTS, SEND_MESSAGE, WAIT_FOR_MESSAGE]`, where `TASK_TOOLS` are the tools you supply. Helpers receive `[*TASK_TOOLS, SEND_MESSAGE, WAIT_FOR_MESSAGE]`, so they cannot create helpers of their own. They run with `report_to="lead"` and `max_turns=15`, while the lead keeps the default of 40 turns from `run_agent`, the shared agent loop.

When the lead calls `create_subagents`, the handler treats each entry of `per_helper_instructions` as one helper's brief and launches that helper with `asyncio.create_task`. The helper's task text is assembled like this:

```python
task=f"{args['base_instruction']}\n\n{brief}".strip() + time_matters
```

The shared `base_instruction` comes first and the individual brief second. `time_matters` is a sentence saying that time matters when latency pressure is on, and an empty string otherwise.

Concurrency is limited to `MAX_HELPERS`, and only unfinished helpers count against it:

```python
free = MAX_HELPERS - sum(not t.done() for t in helpers.values())
```

Briefs beyond the free slots are not started. The tool result lists the `spawned:` names and adds a note of the form "(N not spawned: at most MAX_HELPERS helpers at once)", with the numbers filled in.

Each helper is handed the same `clock` object and the same `show_clock` setting as the lead. The clock line, such as `[elapsed 252s]`, therefore measures the team's time: a helper created partway through the task sees the team's elapsed seconds on its first turn, not 0s.